**Q: The theory is nice, but what does an executive really get from agents on a normal day? Is there a concrete example?**

Jaime DeLanghe, Chief Product Officer at Slack, gave one when she described her Monday to Anthropic: "It's Monday morning, and I've just had my daily briefing that an agent has built for me." Four more items were waiting for her review. One was a recap of the previous week's product workshops, with escalations flagged. Another was a report on AI developments across the web. She also had briefings for that day's meetings, and a stale bio that she had handed to an agent to rewrite. Anthropic uses her routine to illustrate the handoff cycle of Slack's human-agent teams, in which agents prepare material and a person reviews and decides.